**Do I need a cron job to keep Claude's prompt cache alive?**

Only if your traffic has gaps longer than the cache's TTL (time to live). Real Claude API requests that arrive more often than every 5 minutes keep the cache warm themselves, and in that case you shouldn't add an interval re-warm.

Bursty traffic with long idle stretches is where a schedule helps. A re-warm is a `max_tokens: 0` request that runs prefill on your cached prefix without generating output. You have two options:

- Stay on the default cache and re-warm at an interval just under the TTL.
- Switch to `ttl: "1h"` and re-warm less often.

Look at the idle gaps in your request logs before building the job.